**I operate the Claude apps gateway with Google federation credentials and a proxy in front. Did Claude Code 2.1.318 change anything I'd notice in the logs?**

Two changes apply to that setup. First, the gateway now logs a warning when the Google access token from a federation credentials file, the `external_account` kind, is about to expire. Second, the log hints about `listen.trusted_proxies` were improved. They now say to list only a proxy that itself adds the connecting address to the `X-Forwarded-For` header. Going by that hint, a proxy that does not add the address itself should be left out of `listen.trusted_proxies`.